Before an OAuth app goes live, nobody other than its test users can link a Claude organization to it. For that reason, the person who will approve the app for a test customer has to be added as a test user ahead of the linking step. Linking and billing that customer comes after app setup and before testing and publishing. This is the build order for Linked billing in the Claude Platform OAuth beta.